**New to Zoom's workforce tools here. How do I pull forecasts through the API, and can I narrow one down to a particular scheduling group?**

The Zoom Workforce Management API has two endpoints under its Forecasts tag, according to the reference in the Zoom plugin from Anthropic's knowledge-work-plugins repository, and they cover both needs:

```
GET /workforce-management/forecasts
GET /workforce-management/forecasts/{forecastId}/scheduling-groups/{schedulingGroupId}
```

The first lists forecasts and has the operation ID `Listforecasts`. The second gets a forecast for a scheduling group, with the operation ID `Getforecastofschedulinggroup`; its path takes both a `forecastId` and a `schedulingGroupId`. Both are GET requests, and both paths go after the base URL `https://api.zoom.us/v2`.